**What the example /nda-first-review skill reads and reports**

`/nda-first-review` is the example skill in the Claude Academy tutorial on Claude for legal, and it reviews an inbound NDA against the team playbook. It reads the whole agreement, schedules included, as the receiving party. For each playbook position it does three things: it quotes the clause with its section number, says whether the clause meets the position, and rates the risk.